**If I click "Yes, do it" on one of those only-you-can-see-this cards from Claude in Slack, does the whole thing stay private?**

No. In Claude Tag, the card itself (a private suggestion, visible to one person in the channel) is private, but accepting it is not. When you select **Yes, do it**, Claude treats the suggestion as your request and begins the work in that thread. The card goes away, and a message that everyone in the thread can see announces that you accepted the suggestion and quotes its text.

Declining is the option that leaves no post. Selecting **No thanks** removes the card, and Claude posts nothing in the thread.